**Code review: usage tracking for a beta Messages API stream**

The submitted Python handler processes parsed stream events from `POST /v1/messages`:

```python
if event["type"] == "message_delta":
    usage = event["usage"]
    state["output"] += usage["output_tokens"]
    state["input"] = usage["input_tokens"]
    state["context_entry"] = usage["iterations"][-1]
    state["transforms"].extend(event.get("input_transformations") or [])
```

**Line 3 double counts.** The token counts in a `message_delta` event's `usage` are cumulative. Assign `output_tokens` instead of adding it.

**Line 4 is not the total input.** A request's total input tokens are `input_tokens` plus `cache_creation_input_tokens` plus `cache_read_input_tokens`. All three can be null in this event. Anthropic's API bills and rate-limits by token counts, and those counts will not match the visible content one-to-one.

**Line 5 can pick the wrong entry.** `iterations` is the per-iteration usage breakdown and can be null. Context window size comes from the last entry of type `message`. A `compaction` entry must not be used for this, even in last position, because it measures the server-side summarizing request and not the context that was closed. Compacting a ~200k-token context can report only a few thousand tokens. Compaction tokens are also absent from the top-level `usage` fields.

```python
turns = [i for i in (usage["iterations"] or []) if i["type"] == "message"]
if turns:
    state["context_entry"] = turns[-1]
```

**Line 6 merges copies.** `input_transformations` (header `anthropic-beta: thinking-binding-controls-2026-08-01`) first arrives in `message_start`. When `message_delta` resends it, the last copy supersedes earlier ones. After a mid-stream server-side model fallback, that copy describes the model that served the response, so overwrite the list.